Code with Claude, Anthropic's developer conference, was scheduled for three dates in 2026, one for each host city. Anthropic set the San Francisco event for May 6, 2026, the London event for May 19, 2026, and the Tokyo event for June 10, 2026. These dates were published on March 18, 2026.